The first approval gate of Chain 1 in the Claude for Manufacturing plugin is an estimator sending the open questions to the customer. Claude prepares the wording in ready-to-send form but does not dispatch it. The connected systems are treated the same way: the ERP receives no write-back, Microsoft 365 access defaults to read-only, and email never goes out in another person's name. These limits are part of the plugin's `customer-inquiry-intake` skill, which processes incoming requests for quotation.